**How to triage a problem before reporting it against ClaudeForFoundationModels**

Suppose something fails in a Swift app that uses Claude for Foundation Models, the beta package through which Apple's Foundation Models framework talks to Claude. Work through these steps in order.

**1. Rule out a known limit.** A developer who wants to switch on a Claude API beta feature may look for a place to send a beta header and find none. That absence is by design: Apple's provider protocol has no representation for beta headers, so the package cannot send them. The `headers` argument of `.proxied(headers:)` serves a different purpose, which is letting your own proxy authorize the caller.

**2. Identify the layer.** For the behavior of `Transcript`, `Tool`, `@Generable`, or `LanguageModelSession`, consult Apple's Foundation Models documentation, since those belong to Apple's framework. For the underlying Messages API, consult the Claude API reference.

**3. Compare with working code.** The `ClaudeForFoundationModels` repository at https://github.com/anthropics/ClaudeForFoundationModels includes a runnable example next to the package source. Run the example and see how its setup differs from yours. The source is licensed under Apache 2.0.

**4. Search the issue tracker.** It lives in the same repository, and someone may have reported the problem already.

**5. Open an issue.** Anthropic welcomes bug reports through GitHub issues. If the failure reached a general `catch` block, the error's `localizedDescription` holds the API's error message for errors such as an invalid request or a permission error, which is useful text to quote.

**6. Hold the pull request.** Even if you have found a fix, external pull requests are not accepted during the beta period, so describe the fix in the issue.